**Setup passed after my `helm upgrade` with the corrected tunnel domain. Am I done?**

Two steps remain on a Helm install of a Claude Enterprise MCP tunnel with a setup-issued server certificate. First, wait until any rollout has ended and this command lists no `Terminating` pod:

```bash
kubectl -n mcp-tunnel get pods -l app.kubernetes.io/component=gateway
```

Next, restart the pods yourself, because the upgrade doesn't always replace them:

```bash
kubectl -n mcp-tunnel rollout restart deployment/mcp-tunnel
```

The same steps apply whether you corrected the domain or the ID. Use your own install name if it isn't `mcp-tunnel`, and test the tunnel with a tool call afterward. A research preview tunnel in claude.ai needs release 3.0.0 or later for this procedure.